In Workload Identity Federation (WIF) for the Claude API, the Kubernetes projected-token path is an alternative open to EKS workloads. It takes the place of calling AWS STS `GetWebIdentityToken`, which remains the recommended route for AWS. The trade-off is scope against setup effort: projected tokens need fewer configuration steps, but they work only inside a pod. A Lambda function, ECS task, or EC2 instance outside a pod cannot use this path.